What should an agent on Claude Opus 4.6 avoid when something stands in its way, such as a safety check or files it doesn't recognize? It shouldn't skip the check with something like `--no-verify`, and it shouldn't throw out the files, since they may be work still in progress. A developer can state this in the prompt as a general rule that destructive actions are not a shortcut past obstacles. The rule closes the sample prompt that Anthropic provides for balancing autonomy and safety.